**Does Claude Opus 5 take `"between_tools"`? I'd like one agent config for it and Claude Sonnet 5.5.**

It doesn't. Claude Sonnet 5.5 is the only model that accepts `"between_tools"`, so a shared config with that value fails on Claude Opus 5. The Claude API answers a model that doesn't accept it with a 400 `invalid_request_error`:

```text
"thinking.type.between_tools" is not supported for this model.
```

Resolve the error by sending a thinking type that the target model accepts. For thinking off on Claude Opus 5, that is `{"type": "disabled"}` at `high` effort or lower, and Claude Haiku 5.5 works the same way. Your config therefore needs to pick the `thinking` value per model.